**My streaming agent relies on server-side fallback, so I deleted our own refusal retry code. Safe?**

Not entirely; keep a retry path for one case. Server-side fallback (Claude API beta `server-side-fallback-2026-07-01`) normally retries a refused request on another model, but it makes an exception during streaming: when the refusal occurs while a tool-use block is open, meaning a tool call is in the middle of streaming, the API does not retry.

Handling that falls to your code, in two parts. Retry the request yourself, and redeem the fallback credit.

An agent that streams many tool calls can run into this even with a correctly configured `fallbacks` field. When a refusal comes back, `stop_details` and `usage.iterations` are the fields that help confirm the cause.